**`mcp_servers`: size and uniqueness constraints**

Two constraints govern `mcp_servers` as a whole, the array in which a Claude Managed Agents (beta) agent declares its Model Context Protocol servers. The first is size: an agent can declare up to 20 servers. The second is uniqueness: no two entries in the array may share a `name`. An agent that already has a server named `github` therefore needs another name for any further server.